`tools`, then `system`, then `messages`: this is the sequence in which a Claude API request is rendered for prompt caching. A `cache_control` breakpoint covers the rendered prompt up to its own position, so the sequence determines what each marker includes. Tools come ahead of the system prompt, which means a breakpoint on the last system block takes in both of them together. The `messages` render last and fall after that breakpoint.